Claude's pre-built connectors are ready-to-use integrations with popular enterprise tools, and the pre-built web connectors use Remote MCP (Model Context Protocol). The Google Drive connector lets users access, search and reference Drive files in conversations. The GitHub connector covers browsing repos, reviewing pull requests (PRs), searching code and managing issues. The Microsoft 365 connector links Outlook, OneDrive, Teams and other M365 services. These three are examples, and a fuller list of pre-built web connectors exists.